**Q: Unified HIPAA configuration applied ten minutes ago. Can I flip on Claude Code cloud sessions now?**

Not yet. Wait at least 1 hour after the unified HIPAA configuration is applied to your Claude Enterprise organization before an Owner turns on cloud sessions or Remote Control. You don't need to time it yourself: while the hour runs, the **Unified HIPAA configuration** row at **Organization settings > Data and privacy** shows when it ends. One exception applies to organizations that have Zero Data Retention for Claude Code. For them the row shows **Cloud features aren't available yet** instead of an end time, and they should start turning features on once that message is gone. Turn on only what your policies allow.